**Your own server certificate: when it is mandatory**

**Your own server certificate** is the one certificate option that works with `kubectl apply` and Kustomize when deploying the Claude Enterprise MCP tunnel stack. With it, the engineer creates a dedicated certificate authority (CA) and issues and renews the proxy's certificate. The option is also one of two permitted when several clusters share a single CA, the other being **Your own CA**. The **Setup token** option doesn't serve clusters that share a CA.